To save time, a developer at a catering company hands all the actions in a reply to a thread pool. Claude Opus 5.5 had asked to click the quantity field of a desktop invoicing program, type 40, then press Enter. The click failed, and the typing ran anyway.

With the computer use tool (`computer_toolset_20260801`), several `tool_use` blocks in one turn form a batch action. Run them in order, one after another, and answer each with a `tool_result`. Once an action fails, skip the rest, because Claude planned the later actions assuming that the earlier ones succeeded. Skipped blocks still receive a result, marked `is_error: true`, with the text "Not executed: an earlier computer action in this turn failed."

A loop that can run only one action per round trip can set `disable_parallel_tool_use` to `true` in `tool_choice`, which limits Claude to at most one member call per turn.